**Q: One of the Canva designs comes back broken, so the social-content-engine skill throws out that row and redoes all of it, right?**

No, only the faulty design is regenerated. In the skill's worked example, from Anthropic's small-business plugin, each Canva row of the content calendar fires three candidates (alternative designs) in parallel. All three are exported to permanent PNGs, and Claude inspects each one.

On row 1 for the sample HVAC company, Okonkwo Mechanical, candidate 2 comes back with template-default lorem text in the headline. That one candidate is regenerated, and the rest of the row stands. The three good options are then presented as a single carousel, and the owner picks one.